An engineer maintaining a documentation site generator reviews a teammate's folder that teaches Claude to fix broken links. One instruction reads files from a path starting with `../`, and another uses a wildcard pattern wide enough to match far more than the pages being fixed.

The folder is an Agent Skill, a directory of instructions and optional scripts for Claude. What the engineer spotted falls under filesystem access scope, an indicator in the enterprise risk tier assessment. It is rated Medium concern because the Skill might access unintended data.

Three signs belong to this indicator:

- paths outside the Skill directory
- broad glob patterns, meaning wildcard file matches
- path traversal with `../`

Here at least two are present, so the engineer records a Medium finding before approving deployment. The rating sits below High indicators such as code execution or network access patterns, which are assessed for the same Skill.